# Glossary: Terms Used When Configuring `/claude-api hillclimb`

These entries cover the setup of the loop that improves a Claude-powered app by repeated runs of a fixed eval.

**Harness paths.** The files that make up the eval machinery: the runner script, the grader, and every file the eval command executes. The user names them, and they go into `_state.json.harness_paths` as repo-relative paths.

**`--approve-harness`.** The flag with which the user runs the eval runner to accept the current state of the harness files. If any listed file has changed since that run, the runner declines to start. An unreviewed edit therefore shows up as a stopped round and does not silently alter the eval.

**Session allowlist.** The allowlist for the runner command, which is the real boundary. The harness check is a detector, and it notices changes only in files that it digests.

**Noise floor.** The eval's own variation, measured before the loop begins. An effect has to clear it to be distinguishable from chance.

**Delta.** The improvement threshold in the "until plateau" stopping rule. It is set higher than the noise floor, because a threshold below the eval's resolution cannot fire honestly.

**Cost as a goal, versus cost as a ceiling.** A ceiling limits what the loop may spend. A cost goal makes cheaper requests the thing being optimized, and it brings pre-registered adoption gates, cost-specific stopping rules and a fixed lever search order.

**Lever search order (cost goal).**
1. Caching health
2. Prompt audit
3. Model × effort staircase walk
4. Prompt climb on the frozen model
5. Down-left re-probe
6. Registered joint confirm